**`src/bot.ts` in the Chat SDK × Claude Managed Agents quickstart**

`src/bot.ts` contains four things in the quickstart at `managed-agents/chat-sdk` of anthropics/claude-quickstarts: the instance of Vercel's Chat SDK, the web adapter, the message handler and `getUser`. The `getUser` function is the app's auth boundary. Its demo version trusts every caller, which is why the server binds to loopback (`127.0.0.1`) by default. It has to be replaced with a real session lookup before `HOST` is set to `0.0.0.0`.